**The Pylon integration for Claude is read-only, right? Just lookups?**

No. Three of its ten tools are named for creating or updating records: `create_issue`, `update_account` and `update_issue`. The other seven have names that begin with get or search. The Claude Marketplace listing for Pylon, a customer support platform, gives the full set of ten as:

- `create_issue`
- `get_account`
- `get_contact`
- `get_issue`
- `get_issue_messages`
- `get_user`
- `search_accounts`
- `search_issues`
- `update_account`
- `update_issue`

Together these tools cover four kinds of records in Pylon: issues, accounts, contacts and users.